# Code review: moving a Create a Memory script to Google Cloud (Anthropic managed)

A teammate has a curl script that creates a memory, a text document at a path in a memory store, through the direct Claude API. The pull request asks what has to change for Google Cloud (Anthropic managed). This is the current version:

```bash
curl https://api.anthropic.com/v1/memory_stores/$MEMORY_STORE_ID/memories \
    -H 'Content-Type: application/json' \
    -H 'anthropic-version: 2026-10-21' \
    -H 'anthropic-beta: agent-memory-2026-07-22' \
    -H "Authorization: Bearer $ANTHROPIC_API_KEY" \
    -d '{"content": "content", "path": "/P"}'
```

**Comment on the URL.** Swap the host. Create a Memory is available through Google Cloud (Anthropic managed), but those requests are addressed to `claude.googleapis.com` in place of `api.anthropic.com`. The project and workspace segments also go in front of the memory store path.

**Comment on the `Authorization` header.** The header name and the `Bearer` scheme can stay, while the credential changes. Anthropic's Google Cloud example drops `$ANTHROPIC_API_KEY` and supplies a Google access token from the gcloud CLI, by way of `$(gcloud auth application-default print-access-token)`.

**Comment on the other three headers.** Leave them alone. `Content-Type: application/json`, `anthropic-version: 2026-10-21` and the beta header `anthropic-beta: agent-memory-2026-07-22` are all sent on Google Cloud too. The version and beta values match those in the direct Claude API and Claude Platform on AWS examples.

**Suggested revision.**

```bash
curl https://claude.googleapis.com/v1/projects/$ANTHROPIC_GOOGLE_CLOUD_PROJECT/locations/global/workspaces/$ANTHROPIC_GOOGLE_CLOUD_WORKSPACE_ID/invoke/v1/memory_stores/$MEMORY_STORE_ID/memories \
    -H 'Content-Type: application/json' \
    -H 'anthropic-version: 2026-10-21' \
    -H 'anthropic-beta: agent-memory-2026-07-22' \
    -H "Authorization: Bearer $(gcloud auth application-default print-access-token)" \
    -d '{"content": "content", "path": "/P"}'
```

Two lines differ from the original: the URL and the token. The script now needs `ANTHROPIC_GOOGLE_CLOUD_PROJECT` and `ANTHROPIC_GOOGLE_CLOUD_WORKSPACE_ID` set alongside `MEMORY_STORE_ID`.